**Q: I coordinate at a study site. Am I reading Anthropic's clinical trial protocol skill correctly that even a non-serious adverse event must be documented within 24 hours, though it reaches the sponsor on a slower schedule?**

Yes. Subsection 8.3.5 has sites document all adverse events (AEs) in the participant's medical record, which is the source documentation, and in the electronic Case Report Form (eCRF) within 24 hours of becoming aware of them. Non-serious AEs then go to the sponsor through scheduled data transmission, typically weekly or monthly, and the sponsor monitors that data for trends and signals.

Participants have a part as well: they are instructed to report new symptoms immediately, using a 24/7 contact number provided on a wallet card.